**The `messages` argument in the Anthropic SDK for Python**

`messages` is the argument of `client.messages.create()` that carries the text sent to Claude. In the Anthropic SDK for Python it is a list of dictionaries, and each dictionary has a `role` key and a `content` key.

```python
from anthropic import Anthropic

client = Anthropic()

message = client.messages.create(
    max_tokens=1024,
    messages=[{"role": "user", "content": "Hello, Claude"}],
    model="claude-opus-5-6",
)
```

In this request the list holds one entry, whose `role` is `"user"` and whose `content` is the string `"Hello, Claude"`.